**Q: To rotate a secret, our sandbox code deletes the old vault credential and then saves a new one. Is that okay in a `limited` Managed Agents sandbox?**

No, that sequence can leave you without a usable credential. In Claude Managed Agents (beta), don't archive or delete a vault, or a credential in a vault, from within the sandbox as a way of replacing it. Once the archive or delete call goes through, the old vault credential is unusable for good. That stays true when the follow-up call to save the replacement fails, so you could lose the old one and never get the new one. Calls that save vault credentials should come from outside the sandbox: your own machine, your CI or your servers.